**Commands to run and type-check the Managed Agents MCP server (TypeScript) quickstart?**

The MCP server (TypeScript) × Claude Managed Agents quickstart in anthropics/claude-quickstarts needs Bun and has three commands:

```
bun run stdio
bun run http
bun run typecheck
```

Use `bun run stdio` when the client is Claude Desktop or Claude Code. Use `bun run http` when the client is claude.ai, which connects through a custom connector over Streamable HTTP. The third command, `bun run typecheck`, type-checks the project. For the claude.ai path, the project's CLAUDE.md says to have `ALLOWED_AGENT_IDS` set before anything is deployed.